A second-shift supervisor is handed the job of setting up the Claude for Manufacturing plugin because nobody from IT is on site. Partway through, Claude asks about something she has never dealt with, and she is afraid of giving a wrong answer.

The plugin's `onboarding` skill is written for exactly her position. It assumes that the person answering is a quality manager, a supervisor, an estimator or a plant manager, and not an IT admin. For that reason it tells Claude to ask in that person's language and to put one question at a time. It also tells Claude to treat "I'd have to ask" as a complete answer. She can say those words and move on without guessing, and the setup continues.